**Refresh token (Linked billing)**

A refresh token obtains new access tokens for a linked customer without asking that customer again. It matters because of how access tokens behave in Claude Platform's Linked billing beta. Each connection, the link between your app and a customer's Claude organization, gives you an access token for its customer. That token is limited in two ways: it can bill only that customer, and it expires within 1 hour.